# Troubleshooting: auto mode problems in Claude Code

Auto mode is the Claude Code permission mode in which a classifier model reviews actions instead of prompting you. Two different messages point to two different problems.

## Symptom: auto mode is reported as unavailable

Work through the requirements first.

| Requirement | What must be true |
| :- | :- |
| Plan | Any plan qualifies. |
| Provider | Any provider qualifies. |
| Model | The session uses Claude Opus 4.6 or later, Sonnet 4.6 or later, Haiku 5.5, or a Fable model. |
| Organization | On Team and Enterprise, auto mode is available by default, unless an administrator set `permissions.disableAutoMode` to `"disable"` in managed settings. |

Sessions on Amazon Bedrock, Google Cloud's Agent Platform, Microsoft Foundry, or a Claude apps gateway have one more condition: Opus 4.6, Sonnet 4.6, and Haiku 5.5 each need a minimum Claude Code version there. It is v2.1.328 for Opus 4.6 and Sonnet 4.6, and v2.1.293 for Haiku 5.5.

Next, look for `disableAutoMode` in every settings file.

If nothing turns up, the cause may be on the server. Anthropic may have switched auto mode off there, or the server may have refused it for your account. After either answer, the session keeps auto mode off until it ends, so open a new session later.

## Symptom: auto mode "cannot determine the safety" of an action

This message names a model and means that a request to the classifier failed. The failure is usually temporary. Amazon Bedrock is the exception to watch: the message can keep returning there until your account is able to invoke the model that it names.